`BetaClaudeTagSettingsUpdate` holds the settings to change in the beta Claude Tag API. Leaving a setting out of this object means it is unchanged. Sending a setting as null clears it, so it is inherited. Omission and null therefore have different effects: the first keeps what is stored, and the second removes it. The counterpart used when setting a Slack channel up is `BetaClaudeTagSettingsCreate`.